**Two meanings of a 529**

HTTP 529, typed `overloaded_error`, tells you the Claude API is overloaded for the time being. It can occur when traffic across all users is high. A second meaning applies to structured outputs: the API may be unable to compile your request's JSON output schema at that moment. In that case, retry later.